# How to export your Claude data on an individual plan

Anyone on a Free, Pro, Max, or Ultra plan can request a copy of their Claude chat history and user information. The request has to come from the Claude web app or Claude Desktop, because Claude for iOS and Claude for Android can't run an export.

1. Open Settings > Privacy on the web app or Claude Desktop and click "Export data".
2. Watch the inbox of the email address associated with your Claude account. Generating the export may take a short while, and the download link arrives by email once processing is done.
3. Sign in to that same Claude account before you use the link, since the download requires it.
4. Download the file right away. The link expires 24 hours after it's created, and it may work only once. If it expires, repeat steps 1 to 3 for a new one. The exception is a link emailed because your personal account closed, since that export can't be repeated.
5. Check what arrived. If you received only a small file called `manifest.json`, open it to find the links to your data. Stay signed in to the same account, open one link at a time, and let each file finish downloading before starting the next.
6. Unzip each ZIP file into its own folder. Files with the same name may overwrite each other otherwise.

More than one ZIP file can arrive for two reasons. Some newer chats may be packaged separately, and in those chats long tool results may be shortened and some details left out. A large export may also split its list of artifacts across several ZIP files.